# Design Note: Where Trust Is Established Between Claude Desktop and Claude for Government

Claude Desktop finds Claude for Government through the bootstrap address, held in the `bootstrapUrl` setting. Trust is built in stages after that.

**The address holds no secret.** It is identical for all devices and users in an agency and includes neither credentials nor user information, so one profile can safely go to a whole fleet. Requests made to it without a signed-in session are refused.

**Identity is proven in the browser.** Choosing **Sign in with your organization** makes the app ask the host to begin a sign-in. The app displays a pairing code and opens the host's page in the default browser. The user gives an agency email address, passes through the sign-in service to the agency's identity provider, acknowledges the system-use notification, compares the two codes, and approves.

**The session is protected locally.** Claude for Government issues a session for that user, and the app keeps it encrypted on the device.

**Delivered settings need consent on a hand-configured machine.** The **Apply settings from your organization?** window lists the **Gateway base URL** used for model inference. The user confirms that it is on the agency's host before clicking **Allow**, and until then none of the organization's settings take effect. **Quit**, Esc, or closing the window exits the app, and the question returns at the next launch.

**One switch removes the asking.** **Trust bootstrap-delivered settings** (`trustBootstrapDelivery`) appears once **Bootstrap config URL** has a value, and it should stay off. When on, the app accepts everything the host delivers without a prompt, including connectors and helper scripts that run on the device. A bootstrap address from machine-wide device management receives this same trust. Before enabling the switch, confirm that the address is on your Claude for Government host.